Sett appears in Anthropic's customer case study as a small software company in the EMEA region. The product it uses is the Claude Platform, and AWS is listed as the partner. During Sett's implementation of Claude, staff from Anthropic and from Amazon Bedrock gave support on operational matters, and that help allowed the playable-ad company to resolve scaling challenges efficiently.